# Decision guide: repeating NDA reviews in Claude

A legal team that reviews NDAs in Claude has several ways to avoid starting from scratch. Most involve skills. A skill encodes a workflow, so a similar task can be run in the future with the same process.

**You need to know how much attention an incoming NDA deserves.** Use `/triage-nda` from the Legal plugin. Its job is sorting: it classifies an NDA as GREEN (likely standard), YELLOW (counsel review), or RED (full legal review).

**You need the review done by your playbook's steps.** Save your own skill, for example `nda-first-review`. The time to do it is after Claude has reviewed an NDA against your playbook and you have followed up to adjust or correct the result to your standards. Saved at that point, the process is available for Claude to apply to the next NDA. The difference from `/triage-nda` is one of purpose: the plugin's skill sorts by level of review, and yours carries out the steps of your playbook.

**Skills are off for you.** Keep the first message you sent to request the review, and reuse it for the next NDA in place of a saved skill.

**Several reviewers should produce matching reviews.** Share your skill with them. This is available on Team and Enterprise plans, unless skill sharing is off for your organization. Because the skill packages your process, colleagues can run it on their own NDAs and receive reviews in the same format.